**Q: First week with the Anthropic Java SDK. Could someone paste how two GitHub repos get declared together for a single Claude Managed Agents session?**

Build one set of repository params per repository, wrap each as a `SessionCreateParams.Resource`, and gather them with `List.of`:

```java
import com.anthropic.models.beta.sessions.BetaManagedAgentsGitHubRepositoryResourceParams;
import java.util.List;

var resources = List.of(
    SessionCreateParams.Resource.ofGitHubRepository(BetaManagedAgentsGitHubRepositoryResourceParams.builder()
        .url("https://github.com/org/frontend")
        .mountPath("/workspace/frontend")
        .authorizationToken("ghp_your_github_token")
        .build()),
    SessionCreateParams.Resource.ofGitHubRepository(BetaManagedAgentsGitHubRepositoryResourceParams.builder()
        .url("https://github.com/org/backend")
        .mountPath("/workspace/backend")
        .authorizationToken("ghp_your_github_token")
        .build()));
```

Each entry states three things: the repository's `url`, the `mountPath` where it is mounted in the session, and the GitHub token in `authorizationToken`. The two repositories use different mount paths. These types are part of the SDK's beta Managed Agents API.